The "Claude in Academy" setting, which decides whether an organization's members can use the Claude-powered features of Claude Academy (academy.claude.com), is found in Admin settings > Claude Academy. On Team and Enterprise plans, the organization's Primary owner or an Owner can change it, and they can do so at any time. The features it covers are questions to Claude about the learning material and the diagram and quiz tools in lessons.